**Our browser automation sits behind a queue that handles just one action per request to the Claude API. Is there a way to stop Claude from sending several browser actions at once?**

Yes. Set `disable_parallel_tool_use` to `true` inside `tool_choice` on your Messages API request. With the browser use tool (`browser_toolset_20260801`), Claude then returns no more than one member call, such as a single `left_click` or `type`, in each turn.

The price is extra round trips. A search that could arrive as one batch of `left_click`, `type`, and `key` is spread over separate turns, each needing its own request and `tool_result`. Use the setting when your executor can run only one call per round trip. An executor that can loop through several `tool_use` blocks in order handles batches without it.